The **No** answer to the Claude Console's question about your end users, given with Enterprise Frontier Safeguards (EFS) selected, creates or selects the user profile for your whole application on Claude Platform. That profile is marked as non-promptable. For an application with no approved profile yet, two steps follow: copy the profile's ID from the Console's **User profiles** page, and wait for Anthropic's approval.